Between house calls, a plumber named Tobias asks Claude all sorts of things on his Android phone. Sometimes he types a question, sometimes he photographs a fitting he doesn't recognize, and sometimes he speaks because his hands are busy. He wishes each of these were one tap away from the screen he sees first.

The Claude Android widget fits this need. It sits directly on the Android home screen and gives quick access to core Claude features. With a single tap, Tobias can start a new chat, capture an image, or use voice dictation, which covers the three ways he already works. The widget is available on Android 8.0 Oreo and above, and he adds it from the "Widgets" option that appears after touching and holding an empty area of the home screen. Interactions started from the widget count toward his usage limit.